A recruiting software team has just installed its agent server and pointed an agent at a calendar tool server, but no connection is made. A self-hosted Claude Managed Agents server connects to no MCP servers until you name their hosts.

The setting is `mcp.allowed_hostnames` (`CMA_MCP__ALLOWED_HOSTNAMES`), a list of the exact hostnames of MCP servers that the server can connect to. Each host can appear in one of two styles. Alone, it allows every port. As `host:port`, it needs one entry for each port.

```yaml
mcp:
  allowed_hostnames:
    - calendar.example.com
    - crm.example.com:8443
    - crm.example.com:9443
```

Here the calendar host is open on all ports, while the CRM host is limited to two. Choose one style per host: adding a bare `crm.example.com` to this list would name that host both ways, and the server wouldn't start. Restart the servers after editing the file.